**With the Claude Code Managed Settings API, can I send just the one key I'm adding, like a patch?**

Don't. The Claude Code Managed Settings API, currently in beta, replaces a configuration's stored settings with what you send, so a request holding only the new key would leave out the rest. When you copy a setting across the group configurations of an Enterprise organization, send each configuration's complete settings with the copied setting included. Every configuration needs a separate request, and that includes the catch-all, which serves members who match no group configuration. Calls require an Admin API key, which only the Primary Owner can create.